# Worked example: tracing Robin's missing spend in the Claude apps gateway

An admin enabled group logging on the Claude apps gateway by setting `billing_group_tag: team` in the `admin:` block of `gateway.yaml` and redeploying. The gateway writes a `spend.metered` audit event for each request that counts toward spend. A correctly attributed event for the developer Robin would read:

```json
{"ts":"2026-11-12T12:42:56.799Z","evt":"spend.metered","request_id":"d4be8cb3-143f-430c-9898-bbe6c7129127","sub":"robin-0001","billing_group":"payments","model":"claude-opus-4-7","input_tokens":100000,"output_tokens":20000,"cache_read_input_tokens":0,"cache_creation_input_tokens":0,"cents":100}
```

The `payments` total doesn't include Robin's work, so the admin searches the log pipeline, since the gateway itself doesn't store these events.

**Filtering.** The admin selects events where `sub` is `robin-0001` and `billing_group` is missing, then inspects each for `billing_group_ignored`. Two kinds of event turn up.

**The tiny events.** Some have no group and at most one output token. These match Claude Code's usage-limits check, which runs at moments such as startup, and the admin sets them aside.

**The real requests.** The rest show substantial token counts and have no `billing_group_ignored` field. A value of `true` there would have meant that the identity provider didn't send the named group. With the field absent, the admin checks three things on Robin's side. The `attributionProject` setting is present and names `payments`. Claude Code is v2.1.327 or later. Robin trusts the repository's folder, so the repository settings file applies.

**The remaining cause.** Robin signed in before the admin set `billing_group_tag`. The remedy for that case is a new sign-in, so Robin runs `/login` in Claude Code to pick up the change.